**Q: Delete project timed out. How do I check whether it went through?** Claude Enterprise Compliance API, project in the new projects experience.

**A:** A 200 from Delete project is what tells you the project is gone. Since your last call didn't return one, call Get project details with a key that has the read scope, `read:compliance_user_data`, and covers the project's organization. If the project comes back, it is not deleted yet. A 404 usually means it is gone, but only when a read such as List projects returned the project just before the delete. A 403, or a 404 without that earlier read, doesn't show whether the project is gone. Reading the project right before deleting makes a later 404 meaningful.